# Code Review: Tool Search Setup for a 60-Tool Claude API Agent

**Change description:** Our Python agent has 60 tools, including tools for GitHub and Slack. Today all 60 definitions go out in every request to the Claude API, although most requests need only 2 or 3 of them. This change is meant to enable tool search, the feature that lets Claude look tools up when it needs them. Excerpt:

```python
tools = [
    {
        "name": "read_log",
        "description": "Read a log file",
        "input_schema": {
            "type": "object",
            "properties": {"path": {"type": "string"}},
        },
        "defer_loading": False,
    },
    {
        "name": "create_github_issue",
        "description": "Open an issue in a GitHub repository",
        "input_schema": {
            "type": "object",
            "properties": {"title": {"type": "string"}},
        },
        "defer_loading": True,
    },
]
```

**Comment 1 (must fix):** The search tool is missing. Turning on tool search takes two things: `"defer_loading": True` on the tools Claude should look up, and the Anthropic-provided tool that Claude does the looking up with. Add this entry to the list:

```python
{"type": "tool_search_tool_bm25_20251119", "name": "tool_search_tool_bm25"},
```

**Comment 2 (cleanup):** The line `"defer_loading": False` on `read_log` can be deleted. Claude already reads any tool that lacks `defer_loading` in every request, so leaving the key out is enough to keep the tool loaded.

**Comment 3 (looks good):** Deferring `create_github_issue` is the right choice. With tool search on, Claude looks up the GitHub tools only at the point where it needs to open an issue about a bug. The definitions of those tools are then added to what Claude reads, and the other deferred definitions stay out.